`anthropic.BetaToolRunnerParams` configures the beta tool runner in the Claude Go SDK. It wraps a `BetaMessageNewParams` holding the model, `MaxTokens` and messages, and is the second argument to `client.Beta.Messages.NewToolRunner`. A `[]anthropic.BetaTool` slice comes first.

```go
runner := client.Beta.Messages.NewToolRunner(
	[]anthropic.BetaTool{searchDocuments},
	anthropic.BetaToolRunnerParams{
		BetaMessageNewParams: anthropic.BetaMessageNewParams{
			Model:     anthropic.ModelClaudeOpus5_6,
			MaxTokens: 1024,
			Messages: []anthropic.BetaMessageParam{
				anthropic.NewBetaUserMessage(anthropic.NewBetaTextBlock(
					"Search for information about the climate of San Francisco",
				)),
			},
		},
	},
)

finalMessage, err := runner.RunToCompletion(ctx)
```

`searchDocuments` is a previously defined tool. `RunToCompletion` runs the loop to its end and returns the final message along with an error value.